**Q: Can't I just replace every attachment in my Claude eval traces with a short size marker? It keeps the files tiny.**

Not as the default. In traces for hill-climbing a Claude-powered app (improving it round by round against a fixed eval), a bare placeholder like this is only a fallback:

```
<[binary: 12kB]>
```

Use it when the non-text payload really isn't worth keeping. Otherwise, save the image or binary data to a sidecar file and reference it from the trace where it appeared: `![](<path from flow root>)` for an image, a link for other types. The trace text stays small either way, but with a sidecar the analyzer subagent that studies failures can open the real content.